Claude Code, the primary development surface for Anthropic's data scientists and data engineers, was the focus of the data team's earlier post on making Claude accurate at analytics. Recapping that post in August 2026, the team said it had enabled Claude to answer data analytics questions with about 95% accuracy. It credited three primary artifacts: a governed semantic layer, a set of skill files that encode the team's analytical conventions, and an evaluation suite to measure performance.